**Q: I always freeze when I start a spec. It's all in my head, but I can't get it onto the page in order. Do I need to write everything out before Claude Cowork can help?**

No. Put "Interview me first" in your prompt, and Claude Cowork turns the blank page into a guided conversation. Before it writes any of the PRD (product requirements document), Cowork draws out the problem, the users, the constraints, and the metrics by asking you about them. A fuller wording is: "Interview me first about the problem, who hits it, the constraints, and how we'd measure success." Answer honestly, because your interview answers are among the inputs that do the most to improve the draft Cowork produces.